**Priority Tier and Claude Fable 5.2**

Priority Tier on Claude Platform supports Claude Fable 5 but does not support Claude Fable 5.2. The difference matters to any organization holding a Priority Tier commitment. When such an organization changes its model name from `claude-fable-5` to `claude-fable-5-2`, the migrated traffic runs on a model outside Priority Tier, and capacity for that traffic has to be planned separately.